**Only the selected result comes through**

When a customer picks a date, a color or a drop-down option during co-browsing, what gets synchronized is the selected result and nothing more of the control. Date pickers, color pickers and drop-down boxes therefore count as partially synchronized elements in the Zoom Cobrowse SDK. That classification comes from the known limitations described in the Zoom plugin's `zoom-cobrowse-sdk` skill, found in the anthropics/knowledge-work-plugins repository.